A language-learning app has two jobs for Claude. One is answering quick learner questions such as "what is the plural of this noun?" The other is a quarterly review of an entire course for gaps and inconsistent grammar explanations. The developer has built a setting in which the agent splits work among parallel helpers by default, and wonders whether both jobs should get it.

That setting is an orchestration mode, the session-level pattern documented for Claude Platform, and it is costly to run. One user request can spawn many subagent conversations, and this fan-out multiplies token usage. The Python example allows up to 200 queued subtasks in a single call to its Workflow tool (`MAX_TOTAL_SUBTASKS`).

The mode should be reserved for work that justifies the expense. Here the developer turns it on for the course review and keeps it off for learner chat, where delegation stays opt-in per request.